How would you find out that your bucket has quietly stopped taking Sealed Safety Data? With Enterprise Frontier Safeguards (EFS, beta), waiting for an email or a status change is unreliable. Speed matters, because a bucket that stops working needs restoring quickly to avoid data loss, and your Anthropic account team should hear about it just as quickly. The way to catch the failure is to watch the bucket's `slab/` folder for new objects.